# Automatic Versus Manual: What the nextflow-development Skill Handles in GEO/SRA Acquisition

The GEO/SRA data acquisition workflow of the nextflow-development skill, part of the bio-research plugin in anthropics/knowledge-work-plugins, obtains raw sequencing data from NCBI and readies it for nf-core pipelines. Some complications are resolved by its tooling, while others fall to the user.

**Handled by the tool: SuperSeries.** A GEO SuperSeries groups several SubSeries under one ID. Given such an ID, `sra_geo_fetch.py` detects the SuperSeries, follows the link to its BioProject accession and fetches all SRA runs belonging to that BioProject. GSE110004 illustrates the case: it is a SuperSeries whose linked BioProject is PRJNA432544.

**Handled by the tool for mapped organisms only: genome choice.** Common organisms receive an auto-suggested genome, for example R64-1-1 for Saccharomyces cerevisiae. For an organism missing from the genome mapping, the user must specify the genome manually, either after listing the available iGenomes or by supplying custom reference files to nf-core:

```bash
# Check available iGenomes
python scripts/manage_genomes.py list

# Or provide custom reference files to nf-core
nextflow run nf-core/rnaseq --fasta /path/to/genome.fa --gtf /path/to/genes.gtf
```

**Left to the user: the environment.** Python 3.8+ is required, as is network access to NCBI and ENA. Neither supporting library is mandatory. `pyyaml` is an optional dependency for genome config, and `requests` is optional though recommended. They install together:

```bash
pip install requests pyyaml
```